**Decision Guide: Productivity, Customer-Support, Legal or Enterprise-Search?**

These four plugins come from Anthropic's repository anthropics/knowledge-work-plugins. All four have connectors (links from Claude to outside tools) for Slack, Jira and Microsoft 365, so the task at hand is the better basis for choosing.

**You keep explaining your own context again and again.** Choose productivity. It manages tasks, calendars, daily workflows and personal context so that you spend less time repeating yourself. Besides the three shared tools, it connects to Notion, Asana, Linear, Monday and ClickUp.

**Your day is a queue of customer tickets.** Choose customer-support. It triages tickets, drafts responses, packages escalations, researches customer context and turns resolved issues into knowledge base articles. Its further connectors are Intercom, HubSpot, Guru and Notion.

**Contracts and NDAs arrive on your desk.** Choose legal. It reviews contracts, triages NDAs, navigates compliance, assesses risk, preps for meetings and drafts templated responses. Box and Egnyte complete its list of five connectors.

**You need something and do not know which tool holds it.** Choose enterprise-search. It finds anything across email, chat, docs and wikis, with one query running across all of your company's tools. Notion, Guru and Asana join Slack, Jira and Microsoft 365 in its connector list.

A connector can settle a close call among these four. Intercom appears only in customer-support, Box and Egnyte only in legal, and Guru in both customer-support and enterprise-search.